A film studio's script-research assistant uses Claude Fable 5 for live chat, where text streams, and for a button that returns a finished scene breakdown. The developer wants refused requests retried on another model in both places, then wants the conversation to continue.

Server-side fallback works with streaming and without it. Add `fallbacks` and the beta header `server-side-fallback-2026-07-01`, and a safety-classifier refusal is retried on another model. The "Server-side fallback responses" reference describes what a response holds after a fallback in each mode and what to send back on the next turn.

The tool runner works without streaming, but a stream can fail after a fallback. In message threads, send `fallbacks` on every request or on none; a turn that a fallback model wrote isn't stored. The beta is on the Claude API and Claude Models on Google Cloud (Anthropic managed).